How much rewriting does version 1.0.0 of `@anthropic-ai/sdk` require? A developer whose browser extension explains sports statistics counts dozens of hand-written messages and braces for a long week.

Most of them can stay. With the `MessageParam` split in the Anthropic TypeScript SDK v1, only the types changed, and a literal that names its role type-checks as it did:

```typescript
{ role: "user", content: "Hello, Claude" }
```

System-role messages deserve the attention. `SystemMessageParam` differs from the user and assistant types: its `content` is a string or text blocks, so an image block placed there no longer compiles. In `beta`, the system type also accepts `tool_addition` and `tool_removal` blocks. It is the only beta type with `clear_at` and `output_config`, and its `content` is optional.